An agent sometimes needs to reach its user by phone and hear back from them. One plugin in the Claude marketplace is listed for this purpose: the agent calls or texts the user's iPhone or Android phone, and whatever the user says in reply comes back to the agent as text. The plugin that makes this claim in its listing is CallMeMCP Phone.